Finding out which work item ID to stop in a self-hosted Claude Managed Agents environment (beta) requires a different credential from the organization API key that operations tooling uses for queue statistics and stop calls. The lookup refuses that organization key. Send the environment key instead, in the form `Authorization: Bearer $ANTHROPIC_ENVIRONMENT_KEY`, when you call the List Work Items endpoint.